No HIPAA eligibility, and no zero data retention (ZDR) eligibility other than for self-hosted Managed Agents under Legacy ZDR: these two statuses describe data handling in the Claude Managed Agents beta. They are not limited to the endpoint for sessions, whose transcripts persist until deleted. They apply equally to the agent and environment endpoints, so the full set is `/v1/environments`, `/v1/agents` and `/v1/sessions`.